More than 3 million peer-reviewed journal articles can be reached from Claude through a single connector, and the total keeps growing as further collections, databases and newly added articles join it. The connector with this coverage is Scholar Gateway (Beta) by Wiley. A person judging whether it suits a project should know that the Beta draws on Wiley content alone and that access depends on a Wiley subscription.